Skiers opening a resort's app one morning find a lift status card that ends halfway down the mountain. The developer looks up the Claude Opus 5.6 call behind it: HTTP 200, charged as usual. Her code had published whatever fragment came back.

The card was requested with structured outputs, the Claude API feature that holds a reply to a JSON schema. On Claude Opus 5.6 and Claude Sonnet 5.6, when the output never matches the schema, the response is a billed 200 with `stop_reason: "schema_enforcement_failed"`. On Amazon Bedrock the failure is a 400 instead, or an `error` event on a stream.

Her fix is to read `stop_reason` and discard any response carrying that value. Nothing in it is usable: `content` can be empty, the JSON can be cut short, and any tool calls it contains must not run.